**Every pantry lookup resets the meal planner's cache**

After a meal-kit service added a slow supplier-availability check to its planning assistant, prompt caching stopped paying off: almost every quick ingredient lookup was followed by a cache miss. The assistant uses the Claude Messages API, with the supplier check as an async tool and context editing's `clear_tool_uses_20250919` removing old tool results.

The edit fires on an `input_tokens` trigger by default, and it never removes an async call or its results. Those results can keep the prompt over the trigger. Each new ordinary result, such as an ingredient lookup, can then make the edit clear an older one, and every clearing invalidates the cache. The remedy is to set `clear_at_least`, which makes `clear_tool_uses_20250919` clear in larger batches instead of removing a little on each lookup.